**Why a folder's contents have no move records of their own**

Relocating an artifact folder carries its artifacts and subfolders along, yet the Claude Compliance API does not log those contents as separate moves. Only the folder that was itself moved into, out of or between other folders gets an entry in `GET /v1/compliance/activities`. That entry has the type `claude_artifact_folder_moved` and names the folder in `claude_artifact_folder_id`, a tagged ID beginning "cfld_". It covers moves by the owner and by other people alike, with shared folders involved or not.